Shoppers on a ticket-resale site often close the tab while a Go handler is still waiting for Claude to describe a seating section. The developer wants the call to Claude abandoned when the visitor leaves.

The Anthropic Go SDK is built on context-based cancellation. Request methods such as `client.Messages.New` accept a `context.Context`, Go's standard carrier for cancellation, as their first argument. Passing the incoming HTTP request's context ties the Claude API call to that visitor. The client itself is configured with functional options, which are function calls from the `github.com/anthropics/anthropic-sdk-go/v2/option` package handed to the constructor.

```go
client := anthropic.NewClient(
	option.WithAPIKey("my-anthropic-api-key"),
)

// inside the handler, where r is the *http.Request
message, err := client.Messages.New(r.Context(), anthropic.MessageNewParams{
	Model:     anthropic.ModelClaudeOpus5_6,
	MaxTokens: 1024,
	Messages: []anthropic.MessageParam{
		anthropic.NewUserMessage(anthropic.NewTextBlock("Describe the view from an upper balcony seat.")),
	},
})
```

The handler then checks `err` before using `message`.